Priyanka already uses Claude Code every day and is deciding which items on her list are worth sending off to run in the cloud. She works on the server side of a recipe-sharing service.

Anthropic says the web interface of Claude Code on the web (now called cloud sessions) complements an existing Claude Code workflow. It names three kinds of work for which running tasks in the cloud is especially effective:

- Answering questions about how projects work and how repositories are mapped
- Bugfixes and routine, well-defined tasks
- Backend changes, where Claude Code can use test-driven development to verify changes

By that guidance, Priyanka's question about how an unfamiliar repository is laid out is a good candidate. So are a clearly described bug and a backend change that tests can verify.